To show proof under each brewing tip, a coffee roaster's developer tells the model to copy out the supporting passage after every sentence. The copied passages are generated as part of the answer, and they make replies long.

Search results in the Messages API remove the need for that instruction. Brew guides are sent to `claude-opus-5-6` as `search_result` blocks, each with `"citations": {"enabled": true}`, because citations are disabled unless switched on. Every resulting `search_result_location` citation includes `cited_text`, a string with the full text of the cited blocks.

Its value equals `content[start_block_index:end_block_index]` of the cited search result, joined together. If a guide has four text blocks and a citation runs from 1 to 3, `cited_text` holds the second and third blocks, complete and concatenated. That string is not counted toward output tokens, so the app can drop its copy-the-passage prompt and display `cited_text` directly.